**`tasks/get` and `tasks/update`**

`tasks/get` and `tasks/update` are methods of the Model Context Protocol (MCP) tasks extension, `io.modelcontextprotocol/tasks`. Clients poll with `tasks/get`, and they use `tasks/update` for client-to-server input. The redesign in specification revision 2026-07-28 (SEP-2663) put these in place of the blocking `tasks/result` method, with `tasks/update` being new in that revision. The redesigned extension also removed `tasks/list`.